**Q: PDF output from the Claude API: is there something built in, or do I write my own Skill?**

It's built in. Among Anthropic's pre-built Agent Skills, which add specialized expertise to Claude, is a PDF Skill that generates PDF documents. Its identifier is `pdf`. A Python SDK request lists it under `container` and enables code execution, which Skills require:

```python
response = client.messages.create(
    model="claude-opus-5-6",
    max_tokens=16000,
    container={
        "skills": [{"type": "anthropic", "skill_id": "pdf", "version": "latest"}]
    },
    messages=[
        {"role": "user", "content": "Generate a PDF overview of solar power"}
    ],
    tools=[{"type": "code_execution_20260521", "name": "code_execution"}],
)
```

The value `"anthropic"` for `type` marks the Skill as Anthropic-managed, and `"latest"` selects the most recently published version. The model must support the code execution tool.